Using the session's own organization's key avoids the 403 that sandbox code gets on Messages API, Message Batches API, Models API and similar requests with another organization's key. One case still fails on that key, returning 400 (or 400 or 403 with an outside key): a Messages API request that redeems a fallback credit. Claude Managed Agents (beta) introduces both errors for `limited` cloud sandboxes in stages starting December 14, 2026.